A systems engineer at a radio station retired an old archive server and tried to remove it from the list of tools that Claude can reach. The upgrade reported no error, yet the route is still configured.

The station runs MCP Tunnels (private beta), which connects Claude to MCP servers in a private network, and each route under `gateway.config.routes` maps a subdomain prefix to a server URL. The engineer had upgraded the Helm chart with `--reuse-values`. Helm deep-merges map fields, so deleting a route that way silently fails.

The remedy is to maintain a complete values file and not rely on `--reuse-values`. He deletes the route from the full `values.yaml` and upgrades from that file, with the version pinned and no API token required:

```shell
helm upgrade mcp-tunnel \
  oci://us-docker.pkg.dev/anthropic-public-registry/charts/mcp-tunnel \
  --version 0.1.0 \
  -n mcp-tunnel \
  -f values.yaml
```